**I've got a few plugins switched on in my claude.ai account. Will a scheduled task running in the cloud actually have them?**

Yes. Claude Code 2.1.314, released on October 30, 2026, improved scheduled tasks for cloud sessions so that a run in Anthropic's cloud loads the plugins enabled on your claude.ai account. Which plugins the run gets depends on what is enabled on that account. The improvement was described for scheduled task runs that take place in Anthropic's cloud.